**Q: I've put a standing instruction in my settings and I told Claude "go ahead" at the start. That should let `/pre-meeting` save to BlackRock Advisor Center without checking with me, correct?**

No, Claude is still told to ask. The `/pre-meeting` skill in Anthropic's Claude for Financial Advisors plugin lists four things that are not agreement to save a portfolio in the portfolio analytics platform: requesting the prep itself, a "go ahead" that came before the save request and doesn't mention saving, asking for risk or stress figures before being told they need a save, and a standing instruction in the advisor's settings. Agreement has to be your own words in the current conversation, agreeing to a save in the platform.